**How an MCP server learns which files the client cares about**

An MCP (Model Context Protocol) server can concentrate its work more narrowly when it knows which directories and files matter to the client. The protocol has a standard mechanism for this: a server asks a supporting client for a list of filesystem locations, and the client supplies the ones it regards as relevant. Each such location is a "root", and the mechanism is the Roots feature, which has been deprecated since protocol version `2026-07-28`.